**Q: I just installed the product-legal plugin and we've never written down a house style for launch reviews. What will the memo look like?**

With no house format specified, the launch-review skill in Anthropic's claude-for-legal repository uses a default template. It opens with the work-product header and the title `# Launch Review: [Feature name]`, followed by the review date, launch date, reviewer, PRD link and ticket link if a tracker is connected. Six headings come next. Bottom line is first, then Findings by category, with skip-noted categories placed at the bottom. Action items is a table of item, owner, due date and whether the item is blocking. Escalations follows, then Notes for next time, which records patterns that should update the risk calibration table, and finally Citation check.